**Update Project Tags is all or nothing**

Update Project Tags, the Claude Admin API method at `POST /v1/organizations/apps/projects/{claude_project_id}/tags`, applies its changes atomically. On the project that the request names, either every change in the `tags` map applies or none of them does. A request that sets two tags and removes a third can't leave that project with only part of the update. The method is in beta for eligible Claude Enterprise organizations.